# Design note: two device groups, one Claude Desktop fleet

**Context.** A company runs two groups of devices. The developer group uses Claude Desktop on 3P (third-party inference) with the Claude API and Claude Console sign-in. The general group uses standard Claude Desktop, and the company wants no Claude API account sign-ins there.

**Why the general group needs a policy.** Left with no Claude Desktop configuration, a device on version 3.1623.1 or later links from its standard sign-in screen to **Use your Claude API account**. That screen lets anyone enter an API key or click **Sign in with Claude Console** without administrator involvement.

**Decision for the general group.** Ship a managed profile that sets `deploymentMode` to `1p`. This control works on Claude Desktop 4.16336.0 or later, so those devices must be at that version first.

**Decision for the developer group.** Deliver the configuration by MDM profile, by registry policy, or, on Linux, by the root-owned configuration file. A device managed in any of these ways neither offers nor accepts the Claude API account sign-in.

**Timing risk.** A profile applies only from the app's next launch, and an app left running can still offer and accept the sign-in. The rollout therefore includes a relaunch of Claude Desktop.

**Network requirements for the developer group.** Claude Console sign-in needs access to `api.anthropic.com`, `platform.claude.com`, `hcaptcha.com`, `*.hcaptcha.com`, and `challenges.cloudflare.com`. These developers reach Claude Console through single sign-on, which adds `api.workos.com`, `auth.workos.com`, and `sso.claude.com` to the allowed hosts.